Path-based allow-listing for the now-closed Claude Science desktop app on Windows has to cover two locations: the program folder, `%LOCALAPPDATA%\Programs\ClaudeScience`, and the data folder. The program folder alone is not enough. The app unpacks components that it runs, such as the app window engine and the sandbox launcher, under the data folder.